To show accountants how a month-end close went, a bookkeeping startup wants a monitoring panel with one bar for each script that its reconciliation agent ran. The panel is fed by trace data, and it stays empty no matter how the query is written.

The query isn't at fault. The agent runs on Claude Managed Agents (beta, header `managed-agents-2026-04-01`) with async tools, where OpenTelemetry spans are supported. A span is one timed operation in a trace. Two things get no span in such a session: a script, and a call that has no event.

A per-script bar therefore can't come from spans. The panel can use the spans that do exist, such as turn spans and the spans of calls that the API runs. Any call total built from the trace leaves out calls that have no event, and the panel's label should say so.